**Comparing base prices with Batch API prices**

Deciding whether to send a job through the Batch API involves two numbers: a model's base price and the discount for batch requests, which is 50%. Base prices vary by model. Per million tokens, input and output cost $4 and $20 on Claude Opus 5.6, $2 and $10 on Claude Sonnet 5.6, and $8 and $40 on Claude Fable 5.2. The full Claude price list, which includes the batch discounts, is the Claude Platform page named Pricing (https://platform.claude.com/docs/en/about-claude/pricing).